**Q: plugin-dev `test-hook.sh`: flags and default timeout?**

Three options are available in `test-hook.sh`, the plugin-dev toolkit's script for testing a Claude Code hook script against sample input:

- `-v, --verbose` shows detailed execution information.
- `-t, --timeout N` sets the timeout in seconds. The default is 60.
- `--create-sample <event-type>` generates sample test input for the event type you name.

The first command below writes sample input for the `PreToolUse` event to a file. The second runs a hook with verbose output and a 30-second timeout in place of the 60-second default.

```bash
./test-hook.sh --create-sample PreToolUse > test-input.json
./test-hook.sh -v -t 30 my-hook.sh test-input.json
```